**`BetaMCPToolDefaultConfigParam` (Anthropic Go SDK, beta)**

`anthropic.BetaMCPToolDefaultConfigParam` is the type of `DefaultConfig` on `BetaMCPToolsetParam`, the toolset entry of the Claude API's beta MCP connector. With `Enabled: anthropic.Bool(false)`, it disables the MCP server's tools by default. That setting is the basis of allowlist mode, in which only chosen tools are exposed to Claude: each wanted tool is then switched on by name in `Configs`.

```go
{OfMCPToolset: &anthropic.BetaMCPToolsetParam{
    MCPServerName: "my-server",
    DefaultConfig: anthropic.BetaMCPToolDefaultConfigParam{Enabled: anthropic.Bool(false)},
    Configs:       map[string]anthropic.BetaMCPToolConfigParam{"search_tickets": {Enabled: anthropic.Bool(true)}},
}},
```